Predicting churn, conversion, LTV (lifetime value) or lead scores calls for propensity models, and on the Faraday customer context platform those models are named Outcomes. Training them is one part of the behavior modeling that Claude can carry out from natural-language instructions, alongside discovering Persona Sets and building Recommenders. Claude does all three through the Faraday connector, which is listed in the Claude marketplace.